**Q: How is a report from the Small Business plugin meant to start? I'm picturing a big table with notes underneath.**

A: That layout is the one Anthropic's report-builder skill tells Claude to avoid; its bad example is a 40-row table with the summary below it. A report should open with the one sentence that matters, followed by three headline metrics and three findings. Everything else goes in the workbook. The skill's reasoning is that owners ask for a report because they want a decision. A wall of numbers hands the analysis back to them, and analysis is the job they were trying to hand off in the first place.